**Handling `:"session.error"` in a Ruby stream loop (Claude Managed Agents beta)**

`:"session.error"` reports a problem in the session, and the fitting reaction is to log it and continue reading, because work can stay open after an error. The expression `event.error&.message || "unknown"` gives a printable message with a fallback. `:"session.status_terminated"` is treated differently: it is the event on which the loop breaks.

```ruby
stream = client.beta.sessions.events.stream_events(session.id)

stream.each do |event|
  case event.type
  in :"session.error"
    puts "\n[Error: #{event.error&.message || "unknown"}]"
  in :"session.status_terminated"
    break
  else
    # ignore other event types
  end
end
```